A grand jury subpoena served on a company leads to escalation, not to the usual triage of scope, burden and privilege, when the company's counsel uses Anthropic's claude-for-legal repository. The litigation-legal plugin treats this type of subpoena as outside triage scope. Among its stated limits, the plugin's subpoena-triage skill lists "Handle grand jury subpoenas" as something it does not do and says that it escalates them.